When callbacks do not fire in an application built on the Zoom Meeting SDK for Windows, the number one cause has to do with the Windows message loop. That ranking comes from the Zoom plugin's skill for this SDK, which has a guide on it at `troubleshooting/windows-message-loop.md`. Message loop handling is also the third topic recommended to beginners, after the SDK architecture pattern and the authentication pattern, in the path that `zoom-meeting-sdk-windows` lays out.